**`openssl verify` trust check for MCP tunnel certificates**

The `openssl verify` command below tests whether a server certificate you issued for a Claude Enterprise MCP tunnel, `tls.crt`, is trusted by your certificate authority file, `ca.crt`. It needs OpenSSL 3 and runs where you keep those files. Replace `docs.abc123.tunnel.anthropic.com` with one of your routes' hostnames. The trust check passes when the command prints `tls.crt: OK`.

```bash
openssl verify -CAfile ca.crt -no-CApath -no-CAstore -x509_strict -purpose sslserver \
  -auth_level 2 -verify_hostname docs.abc123.tunnel.anthropic.com tls.crt
```